Seeing every Claude session, file, and configuration change for every user lets a security team enable Claude at scale without losing control. That coverage is what Bloom Security's integration with the Claude Compliance API adds to its endpoint security platform, which already governs AI tools, plugins, and MCP (Model Context Protocol) servers throughout an organization. Claude Enterprise plans and Claude Platform customers can use the Compliance API, although it does not provide prompts and model responses for Claude Platform.